**The `url` marketplace source and plugin entries**

A `url` marketplace source is a direct link to a `marketplace.json` file. Claude Code fetches that one file and nothing else from the marketplace, so a relative plugin path such as `./plugins/formatter` can't resolve. Each plugin in such a marketplace needs an object source, for example `github` or `git-subdir`, which tells Claude Code where to fetch that plugin:

```json
{ "name": "formatter", "source": { "source": "github", "repo": "your-org/formatter" } }
```